**Our SPIRE server default TTL is short, but one batch job's registration entry overrides it to several hours. Will Anthropic accept that job's tokens?**

Not with the default limit. In Workload Identity Federation for the Claude API, Anthropic's token-exchange endpoint refuses any identity token whose lifetime is longer than the maximum configured on the federation issuer, and that maximum is 1 hour by default. A JWT-SVID (SPIRE's signed workload token) issued for several hours exceeds it, whichever setting produced the lifetime.

Keep both values at or below the issuer's maximum: SPIRE Server's `default_jwt_svid_ttl` and any override on a registration entry. Switching vendors won't avoid the check, because Anthropic applies it to every SPIFFE implementation and not just SPIRE.